Seven deployment targets are listed in the setup wizard of a language-practice app, and its developer wants each one to flag an unlisted beta header before launch. The app retries refused requests on a second model and wants to avoid paying to cache long conversations twice.

That saving comes from fallback credit, a beta Messages API feature: a refusal returns a token that makes the retry bill as if the conversation had started on the second model. The wizard needs only two rule sets:

- **Four headers** (`fallback-credit-2026-07-01`, `server-side-fallback-2026-07-01`, `fallback-credit-2026-06-01`, `server-side-fallback-2026-06-01`): Claude API, Claude Platform on AWS, Claude Models on Google Cloud (Anthropic managed), Microsoft Foundry.
- **Two headers** (`fallback-credit-2026-07-01`, `fallback-credit-2026-06-01`): Amazon Bedrock, Amazon Bedrock (bedrock-runtime), Claude Models on Google Cloud (Google managed).

Supported models vary by platform, so the wizard should check those separately.